To give a task a total budget of 50,000 tokens in a Python Agent SDK app, pass a dictionary whose `total` key holds that integer to the `task_budget` field of `ClaudeAgentOptions`. The budget is counted in tokens and is an API-side budget. The SDK describes this one-key dictionary with a `TypedDict` named `TaskBudget`.

```python
from claude_agent_sdk import ClaudeAgentOptions

options = ClaudeAgentOptions(task_budget={"total": 50000})
```